**New admin here. A colleague has months of chats, a few projects and lots of uploaded files in Claude Desktop. Is there a copy of all that on Anthropic's side?**

No. When Claude Desktop is deployed through the Enterprise Admin Console, conversation history, projects, memory, and uploaded files stay on the user's device, and Anthropic doesn't store them. Taking them to a different computer means moving the user to the new device.

Local storage doesn't mean the content never leaves the machine, though. Anything Claude reads becomes part of the conversation, and the conversation goes to your inference provider. How it is handled there depends on the provider; with Claude Platform on AWS, for example, conversations are sent to Anthropic.